**`updatedInput` in Claude Code `PreToolUse` hooks**

`updatedInput` lets a Claude Code `PreToolUse` hook modify a tool's input parameters before execution. It replaces the entire input object, so unchanged fields must be sent along with changed ones, and permission rules are evaluated against what the hook returns. Pair it with `"allow"` to auto-approve or `"ask"` to show the user the modified input. `"defer"` ignores it, auto mode can deny the changed call when `permissionDecision` is absent, and `ExitPlanMode` plan changes are limited.

```json
{
  "hookSpecificOutput": {
    "hookEventName": "PreToolUse",
    "permissionDecision": "ask",
    "updatedInput": {
      "file_path": "/path/to/file.txt",
      "offset": 10,
      "limit": 50
    }
  }
}
```